**Web search plus web fetch, both `_20260209`: two sandboxes to set up?** My guess is that each tool needs its own `code_execution` entry in `tools` before the filtering works.

You need neither. When dynamic filtering runs (the internal code execution that the `_20260209` and later web tool versions apply to search results), the Claude API provisions code execution for the request automatically. Both tools share a single execution container, so this definition needs no companion tool:

```json
{
  "type": "web_search_20260209",
  "name": "web_search"
}
```

Should you include a `code_execution` tool anyway, pick `code_execution_20260120` or later. The API rejects older code execution versions alongside these web tool versions. Models that don't support programmatic tool calling require `"allowed_callers": ["direct"]` on these versions, which disables dynamic filtering.